An engineer at a language school is sketching the toolbar for a classroom client: microphone, camera, participant list, screen share, record, chat, and a way to send custom signals such as "next slide" between apps. She asks where each control lives.

In the Zoom Video SDK for Windows, each feature has a helper object fetched from the main interface `IZoomVideoSDK`. The Zoom plugin's Windows API reference gives the core set:

```cpp
sdk->getAudioHelper();      // mic/speaker control
sdk->getVideoHelper();      // camera/video control
sdk->getUserHelper();       // user management
sdk->getShareHelper();      // screen sharing
sdk->getRecordingHelper();  // cloud recording
sdk->getChatHelper();       // chat messaging
sdk->getCmdChannel();       // custom signaling
```

The last accessor breaks the naming pattern: it has no "Helper" suffix and returns `IZoomVideoSDKCmdChannel*`. That command channel is the one she would use for her custom signals.